**Q: What does `zoom_events_exhibitors:read:admin` cover?**

It is a Zoom classic OAuth scope, meaning a named permission for an app, and its description is "View exhibitor information for an event". According to the classic scopes reference in the Zoom plugin of Anthropic's knowledge-work-plugins repository, three Zoom Events APIs are associated with it: Get an exhibitor, List sponsor tiers and List exhibitors. Sponsor tiers therefore fall under this exhibitor scope even though its name doesn't mention them. Creating, updating and deleting exhibitors are listed under different scopes, `zoom_events_exhibitors:write` and `zoom_events_exhibitors:write:admin`.